A client that can't pick up its IAM role's credentials has two fixes, tried in order, when the target is the Claude Managed Agents beta on Amazon Bedrock. Step one is moving to the latest version of the SDK. Should the failure persist, step two is placing the credentials from your AWS profile directly in the shell. AWS CLI version 2 does that with `export-credentials`, where `my-profile` stands in for the name of your profile:

```bash
eval "$(aws configure export-credentials --profile my-profile --format env)"
```